Developers don't have to wait for a feature to join the standard API before using it on Claude Platform. Persistent agent memory shows how: Claude Managed Agents memory stores are in beta on every model, yet a Claude API request can use them by including `agent-memory-2026-07-22` (Amazon Bedrock takes `managed-agents-2026-04-01` instead). The same mechanism opens other experimental features and new model capabilities early. Values like these are known as beta headers.